`responded` is the value of `status.reason.type` that confirms Anthropic has received your team's response to a Safety Case. You find it in the Safety Case file after Anthropic has set `status.type` to `closed`. In Enterprise Frontier Safeguards (beta), a Safety Case is Anthropic's request that your team investigate a set of messages. The value isn't always present: `status.reason` can be `null` in the file even when Anthropic has the response.